**Our model IDs contain our company prefix, and some are Amazon Bedrock ARNs. What gets reported about the model?**

In Claude Desktop on third-party (3P), Claude Code's usage telemetry sends either a placeholder word or the name of the Claude model. For the ID `acme/claude-opus-4-6`, for example, it sends `claude-opus-4-6`.

Two cases can carry the model ID as you entered it: usage metrics for your organization's own reports, and usage telemetry from versions before Claude Desktop 20.24353.0. In those cases the AWS account ID inside an Amazon Bedrock ARN is masked, but that masking requires Claude Desktop 18.19841.1 or later, so check your fleet's versions if ARNs are your concern.